Months after a trade show, an events manager needs the vendor quotes his team stored in Box. He remembers a word from one quote and roughly what the folder was called, but nothing more exact.

The Box connector for Claude gives Claude tools, which are named operations it can use in Box, and four of them concern finding things:

- `search_files_keyword` searches for files by keyword.
- `search_files_metadata` searches for files by metadata.
- `search_folders_by_name` searches for folders by name.
- `list_folder_content_by_folder_id` lists a folder's content, given its folder ID.

The word he remembers suits the keyword search, and the half-remembered folder title suits the folder search, with the listing tool available to show what that folder holds. Administrators manage which tools are available, and existing Box permissions apply.